A mobile developer told Claude Code to keep working until his test suite passes, with a limit on attempts. Some time later it is still going. He wants to know how many rounds it has taken and how many tokens it has spent so far.

He started the task with `/goal`, the Claude Code command that defines what done looks like. With it, an evaluator model checks the condition each time Claude tries to stop and sends it back to work until the goal is met or the turn limit is reached. To check progress, he runs the same command with no arguments:

```
/goal
```

Run this way, `/goal` shows the number of turns and the token usage so far. The Claude Code article "Loop engineering: Getting started with loops" lists this among its ways to review usage.